# Conversation: an `anthropic_access` event appears after a gap

Two engineers who run an organization on Claude Platform are reading their Activity Feed, the Compliance API feed that carries Access Transparency records.

**Priya:** The Compliance API was off for a week. I turned it on again, and now there is an `anthropic_access` event for an access in the middle of that week. How is that possible?

**Tomás:** Anthropic doesn't stop recording Access Transparency events when the Compliance API is off. You just can't read them until it's on again.

**Priya:** So the rest of that week's activity will fill in too?

**Tomás:** It won't. Our organization's other activity wasn't recorded while the Compliance API was off, and there is no way to recover it later.

**Priya:** Back to the event. What does it tell us?

**Tomás:** That someone at Anthropic viewed our data. The event has a reason, and the Access Transparency reason codes explain what that reason means.

**Priya:** And if I want to check the event itself, and not only read it?

**Tomás:** Use the transparency log. That is how Access Transparency events are verified.

**Priya:** I'd like a script to read these events. What does it need?

**Tomás:** Two things. The Compliance API has to be on, and the script needs a key that can read the Activity Feed. Either a Compliance Access Key or an Admin API key works.

**Priya:** Would the same key work for the team on Claude Platform on AWS?

**Tomás:** They don't use a Compliance API key. On Claude Platform on AWS, each request is signed with AWS credentials.